Tracking an app's keywords over time in the AppFollow AI Toolkit plugin for Claude is done with the `/keyword-tracking` command. That name replaced an earlier one, which the plugin's Claude marketplace listing still shows as an alias that will be removed in a later release. The earlier name, now only an alias, is `/aso-analysis`.